# Troubleshooting: an MCP tool created the same booking twice

**Symptom.** A person asks Claude to book one meeting room through an MCP server and ends up with two reservations.

**Likely cause.** The booking API stored the reservation and then timed out before answering. The tool, `book_room`, received nothing and treated the call as a failure even though the room was taken. Claude then called the tool again, and the second request added another booking. This sequence is one reason a tool that changes data carries more risk than a tool that only looks things up.

**Fix: report the uncertainty.** A data-changing tool that cannot tell what happened should say three things in its error: the change may or may not have gone through, Claude should not retry, and the person should check. With the MCP Python SDK, deliver that text by raising `ToolError`, so the result counts as failed:

```python
from mcp.server.mcpserver.exceptions import ToolError

raise ToolError(
    "The booking may or may not have gone through. "
    "Do not retry or book another room. Ask the person to check."
)
```

The same wording pattern suits a food delivery server's `place_order` tool when the ordering API times out in the middle of an order.

**Related check: is booking bundled with searching?** In chat, Claude in Manual mode asks the person to confirm before using a tool, and the person can choose to always allow one. If a single tool both searches and books, always allowing searches also lets bookings through without a prompt. Splitting the work into a read-only `find_available_rooms` and a separate `book_room` lets the person skip prompts for lookups while confirming every booking.